**Decision guide: which PR Review Toolkit agent fits your concern**

The PR Review Toolkit plugin contains six review agents: Comment Analyzer, PR Test Analyzer, Silent Failure Hunter, Type Design Analyzer, Code Reviewer and Code Simplifier. The concern you bring to a pull request points to the agent that addresses it.

**If you suspect the comments no longer describe the code,** the right agent is Comment Analyzer, which checks documentation accuracy against the code as it actually stands. Asking "Are my code comments accurate?" starts that review.

**If you worry that errors could go unnoticed,** choose Silent Failure Hunter. It looks for error handling problems that stay hidden and for logging that is inadequate. The prompt "Review the error handling in this module" sets off silent failure detection.

**If your change introduces or reshapes types,** Type Design Analyzer is the fit. It evaluates type invariants, the conditions a type's values should always meet, along with the quality of encapsulation.

**If you need to know whether the change follows the project's conventions,** Code Reviewer validates that the code complies with project guidelines.

**If your question is about missing tests or hard-to-read code,** the remaining two agents apply: PR Test Analyzer for test coverage and Code Simplifier for simplification.

Each of these agents in PR Review Toolkit concentrates on one part of code quality, so a pull request with several concerns can call for more than one of them.